`for await ... of` is the auto-pagination syntax in the Anthropic TypeScript SDK. List methods in the Claude API return results in pages, and looping over a list call this way yields the items from all pages. The SDK requests further pages as the loop needs them.

```typescript
const allMessageBatches = [];
for await (const messageBatch of client.messages.batches.list({ limit: 20 })) {
  allMessageBatches.push(messageBatch);
}
```